A planner at a defense agency reads that Claude has been cleared for some defense work and asks whether that extends to the department's more sensitive projects. On April 2, 2025, Anthropic described that as a later step. It announced that Claude on Google Cloud's Vertex AI was authorized for FedRAMP High, under the federal program for assessing cloud security, and for DoD Impact Level 2 (IL2), for work with non-controlled unclassified information. Anthropic said this availability laid groundwork toward future IL5 compatibility, which would enable use with more sensitive Department of Defense workloads. As of that announcement, the planner could count on environments authorized up to IL2 and had to treat IL5 as future.